**We have two gateway aliases that Claude Desktop doesn't recognize. One model accepts 500K tokens and the other 300K. Can I give each its own `CLAUDE_CODE_MAX_CONTEXT_TOKENS`, or do I just pick the bigger number?**

Pick the smaller one, `300000`. The variable applies a single value to every unrecognized model ID on the device for which a Claude Desktop session on an LLM gateway would otherwise assume 200K tokens. With `500000`, sessions on the 300K model would assume more than it accepts, and requests past that limit fail. The session then compacts and retries only when the provider's too-long error reaches it unchanged. Put the value in the `env` block of Claude Code managed settings on each device. Since new managed settings can replace Claude Desktop's policy, including the sandbox, follow "Add a key to Claude Code managed settings".